**Q: Swapped the model ID to `claude-sonnet-5-6` and now `budget_tokens` gives me a 400. Why?**

Claude Sonnet 5.6 doesn't accept a thinking budget, meaning a token count that you set for the model's reasoning. On the Messages API, a request containing `thinking: {"type": "enabled", "budget_tokens": N}` is rejected with a 400 error and this message:

```text
"thinking.type.enabled" is not supported for this model. Use "thinking.type.adaptive" and "output_config.effort" to control thinking behavior.
```

Changing the number won't help, because the `enabled` type itself is what gets refused. Switch to `thinking: {"type": "adaptive"}`, where the model determines when and how much to think, and steer the amount with `output_config.effort`. Budget code written for a model such as Claude Sonnet 4.6 needs this change.